To have members of a Claude Team or Enterprise organization see the Primary Owner's name and email in Settings > Account once more, rather than a designated person or team, a Primary Owner or Owner deletes the internal help contact. They do so by opening the Internal help contact section and clicking "Remove contact."